Listing plugins, looking up a version or reading installation settings through the Claude Enterprise Plugins API adds nothing to the Compliance API Activity Feed. A single read is treated differently: fetching the files of a plugin that a member owns. That download emits `claude_plugin_archive_accessed`. Do not use the feed as a complete download log, though, because the platform does not guarantee that the event is written.